Priya manages IT for a logistics company. A department head asks her who currently belongs to the team's access group, and she wants to pull that roster with a script rather than piece it together by hand.

The Claude API's organization endpoints include one for this job: List RBAC Group Members. It lists the members of an RBAC Group, the API's term for a group that Users are added to and removed from. Since Priya only needs to read the membership, she sends a GET request:

```
GET /v1/organizations/rbac_groups/{rbac_group_id}/members
```

She replaces `{rbac_group_id}` with the ID of the group that the department head asked about. The path ends in `/members`, and no user ID appears in it. The method matters, because the same path called with POST is a different endpoint, Add RBAC Group Member, which adds a User to the group.